**Checking a batch through AWS**

Sam's insurance-tech team uses Claude Platform on AWS, and his shell holds AWS credentials. He copied a command that calls `api.anthropic.com` with a Bearer API key, but he needs the version for his platform to check on a bulk job.

On Claude Platform on AWS, the Retrieve a Message Batch call goes to a regional AWS host and is signed with SigV4, which curl does through `--aws-sigv4`:

```bash
curl https://aws-external-anthropic.$AWS_REGION.api.aws/v1/messages/batches/$MESSAGE_BATCH_ID \
    -H 'anthropic-version: 2026-10-21' \
    --aws-sigv4 "aws:amz:$AWS_REGION:aws-external-anthropic" \
    --user "$AWS_ACCESS_KEY_ID:$AWS_SECRET_ACCESS_KEY" \
    -H "x-amz-security-token: $AWS_SESSION_TOKEN" \
    -H "anthropic-workspace-id: $ANTHROPIC_AWS_WORKSPACE_ID"
```

The access key ID and secret go in `--user`, the session token in the `x-amz-security-token` header, and the workspace ID in `anthropic-workspace-id`. Sam's region appears twice, in the hostname and in the signing string.